**Where the question goes when Claude is shown a picture**

The question about an image travels in the same `user` message as the image, as a separate block. In Anthropic's examples for Python and for the `ant` CLI, the picture leads and the question follows, which is why the wording says "above." Both blocks sit in the message's `content` array, shown here in the YAML that `ant messages create` takes:

```yaml
messages:
  - role: user
    content:
      - type: image
        source:
          type: url
          url: https://platform.claude.com/docs/images/vision-example.jpg
      - type: text
        text: What is in the above image?
```